**Q: I lead an engineering team, and we've read about half a dozen ways to structure AI agents. How are we supposed to pick one?**

Anthropic's "Building Effective AI Agents" guide offers a decision framework for this choice. Its principle is to match architectural complexity to business value rather than to choose on technical sophistication. Before looking at specific patterns, it has enterprise teams answer these questions:

1. What level of control do you need?
2. How complex is your problem domain?
3. What are your resource constraints?
4. Do you need deep domain expertise?

The guide frames the task as selecting an approach that fits a team's specific constraints, which it names as budget, timeline, complexity and risk tolerance.